The first step in adding a key to Claude Code's administrator policy, for Claude Desktop on third-party (3P), is finding out whether the machine already has such a policy. Claude Code's policy locations are not the same as Claude Desktop's, so the search covers the Claude Code ones. On a Mac, existing Claude Code managed settings may arrive through a configuration profile for Claude Code, or sit in this file:

```
/Library/Application Support/ClaudeCode/managed-settings.json
```